**Q: A prospect just told me a rival costs less than we do. Does the marketing plugin's competitive-brief skill give reps anything to say back?**

It does. The battlecard in Anthropic's competitive-brief skill includes an objection-handling table that pairs prospect statements with template responses. For "[Competitor] is cheaper", the response opens with "Here is what that price difference gets you..." Two more pairs are included. When a prospect says "[Competitor] does X too", the template is "Here is how our approach differs..." When the prospect says "I've heard good things about [Competitor]", the reply is "They are strong at X. Where we differ is...", which acknowledges the competitor's strength before stating the difference. The bracketed name, the X and the trailing ellipses are placeholders to fill in.